**My recovery upload after `registration_pending` went through. Do I track the first version or the second? And what should the code do on the unhappy path?**

Track the second: when the re-upload to the Plugins API succeeds, continue with the version in that response.

On the unhappy path, the re-upload returns `registration_pending` too (files stored, skills not fully registered with claude.ai), and that response's `x-should-retry` header decides what happens. A value of `true` means the server treats the failure as temporary, so wait for the time in `retry-after` and upload the same files again. Cap those repeats at a limit you choose, because every upload stores another version. A value of `false` means stop and contact support with the `request_id`.